**`domains.update` for Claude Tag in the Python SDK**

`client.beta.organization.claude_tag.bundles.domains.update` is the Python SDK method that changes a domain entry, a Bundle rule that allows or blocks requests. It belongs to the Claude Tag API, a beta for Claude Enterprise organizations only. The domain entry ID is the positional argument and `bundle_id` is a keyword. This call converts an allow entry into a block entry covering every request to its hosts, then prints the new action:

```python
client = anthropic.Anthropic()

domain = client.beta.organization.claude_tag.bundles.domains.update(
    "apr_01Tk7mWb4XcQ9dF2yLs8Vn3e",
    bundle_id="capp_011CZkZjLP1cWxj5EtMmdgbq",
    match={"ports": None, "methods": None, "path_patterns": None},
    action={"type": "block"},
)

print(domain.action.type)
```